Four hundred days of sales history is the minimum needed before a seasonal multiplier is computed for an inventory order. The number covers one full year and adds enough overlap for the same weeks to be compared across two years. Below it, the instruction to Claude is to skip the calculation and put the question to the owner. This rule appears in the seasonality reference of inventory-planner, a skill in Anthropic's Small Business plugin.